**Decision guide: choosing an improvement strategy for ticket routing with Claude**

You classify support tickets by intent (what the customer is asking for) with the Claude API, and you have already applied standard prompt engineering and guardrails. In complex scenarios, three additional strategies can help: a hierarchy of classifiers, example retrieval from a vector database, and explicit edge case handling. Match the strategy to the situation.

**Do you have 20 or more intent categories?** Consider a hierarchical system that uses a mixture of classifiers in place of one prompt. Every added class calls for more examples, and a single prompt holding all of them can become unwieldy. The cost is latency, since several classifiers are involved in routing a ticket. Anthropic recommends building the hierarchy on Haiku, the fastest model.

**Do your tickets vary widely?** Nothing improves classification performance as effectively as examples, but highly variable requests can demand more of them than one prompt can reasonably include. Keep a dataset of examples, run a similarity search over it with a vector database, and retrieve the ones most relevant to each incoming ticket.

**Do you expect particular kinds of ticket to be misrouted?** Common trouble spots are implicit requests, dissatisfied customers whose emotion overshadows the problem, and tickets raising several issues at once. Your business may have others of its own. For each, consider adding explicit instructions or examples to the prompt that show how the case should be handled.

| Situation | Strategy |
|---|---|
| 20+ intents | Taxonomic hierarchy of classifiers, on Haiku |
| Highly variable requests | Vector database similarity search |
| Known edge cases | Instructions or examples in the prompt |